**`stream_until_end_turn`**

`stream_until_end_turn(client, session.id)` is a Python helper in the Claude Cookbook's `utilities.py` that packages the canonical streaming loop for Claude Managed Agents. The loop iterates over a session's event stream and matches on `ev.type`. It prints text blocks for `agent.message`, prints the tool name for `agent.tool_use`, and breaks either on `session.status_idle` with an `end_turn` stop reason or on `session.status_terminated`. Written out, the pattern is:

```python
for ev in stream:
    match ev.type:
        case "agent.message":
            for b in ev.content:
                if b.type == "text":
                    print(b.text, end="")
        case "agent.tool_use":
            print(f"\n[{ev.name}]")
        case "session.status_idle" if ev.stop_reason and ev.stop_reason.type == "end_turn":
            break
        case "session.status_terminated":
            break
```